Showing a chart, a form or a video player directly inside a conversation goes beyond the core Model Context Protocol (MCP). The 2026-07-28 specification points to an optional extension for interactive UI elements rendered inline, available when both the client (the host application's connector) and the server opt in with explicit support. That extension is MCP Apps.